A pub trivia app asks Claude for questions in JSON, each with a prompt, four choices and a difficulty label. The developer's cleanup code strips chatty introductions and patches missing fields, and it grows with every new surprise.

Structured outputs replaces that cleanup. This Claude feature guarantees JSON that is validated against a schema, a description of the fields the reply must follow. In the Messages API the setting is `output_config.format`. An `enum` in the schema also limits a value to fixed options, useful for the difficulty label, apart from capitalization on Claude 5.5 and earlier models.

The request should end `messages` with a `user` message. A prefill, meaning a final `assistant` message for Claude to continue, does not mix with it: on Claude 4.5 and earlier models, a prefill plus `output_config.format` returns a 400 error, and all other models return a 400 error for any prefill.